Diners chatting with a restaurant group's assistant ask for a table on Friday night, and only the group's own booking database knows what is free. The developer wonders whether Claude would need to run his availability function itself.

With custom tools on Claude Platform, it doesn't. A custom tool is one the developer defines, and the work is divided in a fixed way: Claude asks to call the tool, the developer's code runs it, and that code returns the result.

So he defines a tool for checking availability. When a diner names a date, Claude requests the call, his backend queries the booking database, and the open times go back to Claude. If his code doesn't run the tool and send the result, Claude has no answer from the database. On the Messages API, the developer writes this tool loop.